**History edits that break thinking after compaction**

Four edits invalidate retained thinking when a Claude API conversation on a preserved-thinking model, for instance claude-haiku-5-5, continues after compaction (beta header `compact-2026-09-04`): modifying a retained message, resending a message the summary already covers, dropping a message at the boundary between summarized and retained history, and inserting one there. The retained part has to pick up precisely where the summarized part ended, in its original form. These retained messages following the compaction block are the kept turns.